**What happens to a plain string after my tool returns it to the Claude tool runner, and is a string the only allowed return value?**

A returned string is turned into one text content block. It isn't the only option. With the tool runner, the beta feature in Anthropic's SDKs that executes tools when Claude calls them, a tool's result is either a string or content blocks, and which form applies depends on the tool signature in your SDK. Content blocks can be text, image or document blocks, so a tool is able to send back multimodal results. Structured data such as a JSON object or a number has to be encoded as a string before it's returned.